Lucia keeps a sticky note on her monitor reminding her to check whether her agency's Claude for Government credits are running out or about to lapse. She owns the only organization on its billing account and wants a quick visual signal instead of doing arithmetic.

The credit panel in the **Self-managed tiers** view of the Analytics page gives her one. A **Low balance** badge appears as the balance runs low, and a **Depleted** badge replaces it when no credits remain. When credits expire within 30 days, the panel also shows how much expires next and the last day it can be used. That day is given in UTC, so Lucia should not read it as her local date.

The panel appears for organizations that manage their billing account or are alone on it, and tenant administrators see it either way.